Reviewing a freshly written migration plan, a tech lead at an insurance software firm notices two blank sections. He wonders whether the work was left unfinished.

If the plan came from the audit step (Step 0) of Anthropic's single-agent-loop-kit, the blanks are expected when they are "Evals" and "Changes". To write the plan, Claude copies `templates/PLAN.md` to `single-loop/PLAN.md` and fills in every section except those two.

Each has its own time. "Evals" is filled in by step 1 of the skill. "Changes" is filled in as each change is made, and the audit itself changes nothing in the code. Any other empty section would be a gap, because the audit is meant to complete the rest. The plan is the document the person reads, while `single-loop/inventory.tsv`, with one row per agent, serves as the backing record.